Aaliyah has a finished image holding the Claude Code executable and is filling in the deployment form for her hospital group's container platform. Three fields remain: what to run, how to pass settings and passwords, and which port to expose.

For the Claude apps gateway, the container command is:

```bash
claude gateway --config /etc/claude/gateway.yaml
```

The `--config` flag points to `gateway.yaml`, the file that the gateway reads at boot. Aaliyah mounts that file read-only at `/etc/claude/gateway.yaml` and supplies the secrets as environment variables.

The port comes from the `listen.port` setting, which defaults to `8080`. If she leaves `listen.port` unset, she enters `8080` in the form. If she sets another value in the config, the Claude apps gateway listens there, and the platform has to send traffic to that port.